A failed step-up verification, or a rotated credential on a trusted device, leaves a record in the Compliance API Activity Feed only if the parent organization has verified the domain of that member's email address. The feed treats both kinds of event as belonging to the member's account and not to an organization. The step-up group consists of `step_up_authentication_succeeded`, `step_up_authentication_failed`, and `step_up_credential_enrolled`. The device group consists of `trusted_device_enrolled`, `trusted_device_credential_rotated`, and `trusted_device_revoked`.